`access_type` has a different spelling across the Claude Platform SDKs and tools: `accessType` in Java and PHP, `AccessType` in C# and Go, and `--access-type` in the CLI. For a customer who applies to Anthropic for Enterprise Frontier Safeguards (EFS) and has no user profile yet, the platform creates one with this value:

```json
{"access_type": "application"}
```

When the customer serves Claude to customers of their own, the platform uses two user profiles.